**Q: I assumed that using Claude Code with Microsoft Foundry always keeps requests on Azure. Is that right, and how is the data encrypted at rest?**

That assumption doesn't hold for every deployment. For Claude Code on Microsoft Foundry, encryption at rest depends on the deployment's hosting option, which is either Hosted on Azure or Hosted on Anthropic.

With a Hosted on Anthropic deployment, requests route to Anthropic infrastructure, where data is protected by AES-256 disk encryption. For a Hosted on Azure deployment, look up where that option processes and stores data instead of assuming the Anthropic details apply. Start by checking which hosting option your Foundry deployment uses.